A woman plans to launch her ceramics store on Shopify over a single weekend and expects to rely on the built-in assistant throughout. She wants to know whether Shopify treats that assistant going down as a minor inconvenience or as a real problem.

Andrew McNamara, Vice-President & Head of Machine Learning at Shopify, addressed this in Anthropic's case study about Sidekick, Shopify's Claude-powered commerce assistant. "Resiliency and uptime are so critical," he said. He tied availability directly to new sellers: "If we're delaying a merchant's first sale because Sidekick isn't there for them, we take that very seriously." The case study described the combination of Claude's capabilities and Google Cloud's infrastructure as critical to keeping Sidekick at the availability merchants depend on.